**Q: I've shipped a few Claude features and I still judge my prompts by eyeballing the outputs. Is there training from Anthropic on testing prompts properly?**

Look at the "Prompt evaluation" module in the Claude Academy course "Building with the Claude API". An eval is short for an evaluation, and the module follows one through its stages. After an opening lesson titled Prompt evaluation, it presents A typical eval workflow, then Generating test datasets, then Running the eval. Grading gets two separate lessons, Model based grading and Code based grading. A quiz on prompt evaluation ends the module, which is the second one in the course and sits just before Prompt engineering techniques.